**Connecting extra tools to Claude Code without the command line**

People who work with Claude Code in VS Code, in the desktop app, or on the web don't have to move to a terminal to connect outside tools. Those three are among the surfaces that support adding MCP servers, the Model Context Protocol tool providers that let Claude Code reach things like databases and issue trackers. For anyone who prefers typing commands, the same job is available through the Claude Code CLI.